While tidying the workspace, a release engineer archives an old outage channel whose last message still says the problem is ongoing. He wonders whether Claude will keep reporting it as open, and whether Claude might rewrite the status to fix the mismatch.

The `ONCALL.md` policy template in Anthropic's On-Call Kit covers both questions. An archived or deleted incident channel or thread means resolved, regardless of what its frozen text says. The template's reasoning is that "nobody works an incident in a place that no longer exists."

As for editing, the policy says Claude never changes an incident's state (rule 2). The four states are `active`, `stale`, `mitigated` and `resolved`, and Claude applies the lifecycle rules only when deciding what to report. For the archived channel, Claude treats the incident as resolved in its reporting and does not touch the state itself.